The general safety blocklist is the only host restriction left when a Claude Managed Agents (beta) cloud environment uses `unrestricted` networking. Hosts on the blocklist are unreachable, and code in the sandbox can send requests to every other host on the internet. The blocklist should not be read as an allowlist. It places no limit on which remaining sites the agent visits, and it has no say over the actions the agent takes once it reaches them.